A sales operations agent built on the Claude API has two problems. Producing a weekly report takes many tool calls in a row, which is slow and token-hungry. The company has also connected hundreds of tools, and the developer hand-picks a subset for each request.

Each problem has its own feature. Programmatic tool calling lets Claude call tools from within code execution, which reduces latency and token usage in multi-tool workflows. That suits the weekly report.

The tool search tool lets Claude dynamically discover and load tools on demand from large tool catalogs. It takes over the job of the hand-picked subsets, since Claude finds the tools it needs.

Both launched in beta on November 24, 2025. Since February 17, 2026, neither programmatic tool calling nor the tool search tool requires a beta header.